`thinking: {type: "adaptive"}` is the thinking setting to use on the Claude API with Fable, Mythos 5/5.1/5.2, Opus 4.6+ and Sonnet 4.6+. Older models take another form, `thinking: {type: "enabled", budget_tokens: N}`, where `N` stands for the token budget. In the Anthropic Python SDK, the two forms are passed as dictionaries:

```python
# Fable, Mythos 5/5.1/5.2, Opus 4.6+, Sonnet 4.6+
thinking={"type": "adaptive"}

# older models; N is the token budget
thinking={"type": "enabled", "budget_tokens": N}
```